USD3,600 in cash is the stipend that goes to each student chosen for Anthropic's campus role, whether that person is an undergraduate, a master's student, a PhD student or a postdoctoral researcher. The payment is subject to program terms. Students are not charged to submit an application or to take part. These terms belong to the Claude Campus Ambassadors program.